**Q: Something in my MCP app widget is being blocked. Which console shows the errors?**

Open the iframe's own devtools console, not the main app's. An MCP app widget, the interactive HTML that a host renders inline in chat, runs in an iframe under both an HTML `sandbox` attribute and a restrictive Content-Security-Policy (CSP). The `apps-sdk-messages.md` reference in the `build-mcp-app` skill, part of the `mcp-server-dev` plugin, advises checking the iframe's console when in doubt, because CSP violations are logged there. CSP rules such as `style-src`, `font-src` and `img-src` are behind several common widget failures, including external CSS, fonts and images that don't load.